Fans using a cycling-news recap bot complain that it seems vague about the mid-2026 race season. The bot runs on Claude Opus 4.8 and answers from the model's own knowledge.

The figure to check is the reliable knowledge cutoff: the date through which a model's knowledge is most extensive and reliable. For Claude Opus 4.8 it is January 2026, and the training data cutoff is January 2026 as well.

Every model in the current lineup reaches later:

| Model | Reliable knowledge cutoff |
| --- | --- |
| Claude Opus 5.6 | Oct 2026 |
| Claude Sonnet 5.6 | Oct 2026 |
| Claude Fable 5.2 | Jun 2026 |
| Claude Haiku 5.5 | Jun 2026 |

Since the developer wants the most recent knowledge available, Claude Opus 5.6 or Claude Sonnet 5.6 fits best. Each is nine months ahead of Claude Opus 4.8 on this measure.